`javascript_exec` is the action in the Claude Messages API browser toolset that executes JavaScript in the page context. Its input type is `BrowserJavaScriptExecInput`. The code runs with access to the DOM, `window` and page variables, and the action returns the value of the last expression. The code should be written as the expression to be evaluated, and it must not use `return`. The input below supplies a bare expression whose value is the result:

```json
{
  "text": "typeof window"
}
```